**Q: Claude says my Binder Gauntlet run is finished. Can I get it to audit its own output before I start reading?**

Yes. Step 5 of Route A (Claude Code on a GPU machine you control) in Anthropic's Binder Gauntlet guide supplies a self-check prompt that takes about 5 minutes. Paste it when Claude says it has finished:

```
Before I read the panel: re-open designs.csv, report.md and dossier.md and check them against
what actually ran. For each design confirm the model file exists and the sequence in it matches
the row. List any number in report.md or dossier.md that you did not compute in this session,
and anything the dossier's "not checked" section is missing. Then tell me the three designs you
are least sure about and why.
```

Here `designs.csv` is the table of designs, `report.md` the written account of the run, and `dossier.md` the validation dossier. The prompt asks for file and sequence matches, uncomputed numbers, gaps in "not checked", and the three least certain designs.